The `messaging` resource has a read scope and a write scope among the Zoom Contact Center entries in the Zoom plugin's granular OAuth scopes reference. `contact_center:read:messaging:admin` belongs to the "List message history" endpoint, and `contact_center:write:messaging:admin` belongs to "Send a message". Two other history endpoints, "List work item message history" and "List email message history", use a different resource and share `contact_center:read:engagement_log:admin`.